Changing, archiving or deleting one of the road trip planner's Claude Managed Agents resources in the Console blocks the quickstart's next setup run, if that resource is listed in `claude-lock.json`. Read the plan to learn which one it is and the reason. Then run the command below, which overwrites the Console edit or creates a replacement, and run `./agents/setup.sh` once more. The message that signals this situation is `refusing to apply`.

```bash
ant apply --force agents environments vaults
```